An IT team at a biotech firm on Claude Enterprise keeps an internal dashboard of how staff work with Claude. Researchers now use Claude Science, and the finance group uses Claude inside spreadsheets and slides. The team has been asking people to paste in their conversations by hand.

The Compliance API's local session endpoints, which cover sessions on users' machines, replace that chore. Since August 26, 2026, they also return transcripts of Claude Science sessions and of Claude for Microsoft 365 sessions in Excel, PowerPoint, Word, and Outlook. This coverage is in beta for Claude Enterprise organizations.

No new credential is needed: the existing Compliance Access Key works, with the `read:compliance_user_data` scope. To sort results by product, the dashboard reads the `product_surface` value. Claude Science sessions carry `claude_science`. Microsoft 365 sessions carry values beginning with `office_agents`, so the code should match on that prefix, not on one exact string.